At a small logistics company, Hana wants Claude to have a sensible toolset in any Slack channel that nobody has configured. She has been searching the per-channel pages for a catch-all option without finding one.

What she needs is the organization's default environment, the last fallback for Claude Tag channel sessions. An environment supplies the sandbox's setup script, environment variables, and network access level. An Owner chooses the default under **Cloud sessions** at `claude.ai/admin-settings/claude-code`.

Claude reaches the default only after finding nothing earlier in its order: the channel's **Environment** setting, a matching workspace channel rule, the workspace's setting, a matching rule for all workspaces, and the setting on the **Slack** page. Any of those takes precedence. The default also doesn't apply in a channel where a guest puts Claude on channel-only access, because those sessions use the standard environment.